Hand-built transports, limits, timeouts and HTTP clients work with the Anthropic Python SDK only when they come from the right library. Up to the 1.0 release, code of this kind was written against `httpx`. From 1.0 on, the `anthropic` package turns such `httpx` objects away, or a Claude API request that uses them fails when it is sent. The library to build them from is `httpx2`, and one import line brings it in under the old name:

```python
import httpx2 as httpx
```